**Can I leave one extra Compose host on the old tunnel value until next week? I figure a misconfigured host just sits idle.**

It doesn't sit idle. On a Claude Enterprise MCP tunnel running on Docker Compose with your own server certificate, an added host (one you added beyond the first host) that has a wrong domain or ID still takes calls, and it fails them.

Correct `TUNNEL_DOMAIN` or `TUNNEL_ID` in `.env` on each added host where the value is wrong. When the tunnel ID is what changed, also store a connect token on that host, in `data/connect-token`. Then apply the change on each host whose `.env` or token changed, one at a time. Research preview tunnels in claude.ai need release 3.0.0 or later for these steps.